# Marketplace trust in Claude Code

A marketplace is the catalog from which Claude Code fetches plugins. Its name places it in one of three tiers: official, community, or third-party. The name says nothing about what each plugin inside it does.

The install flow reflects this. A plugin's details pane, opened from the **Discover** or **Marketplaces** tab of `/plugin`, carries one trust warning, worded identically for every plugin from every marketplace. It says that plugins can run code on your computer with access to your files and shell, that Anthropic does not control the MCP servers, files, or other software they include, and that Anthropic cannot verify that they will work as intended or stay unchanged. An organization can add its own words: text set as `pluginTrustMessage` in managed settings is appended to the warning.

Because the warning does not distinguish between marketplaces, learning where one came from is your own check. The shell command `claude plugin marketplace list` prints, for each marketplace, the source it was added from, for example a GitHub repository or a directory.

Borrowed names are handled by refusal and not by a warning. If a marketplace you added uses an official or community name while its source lies outside `github.com/anthropics/`, Claude Code stops loading both the marketplace and the plugins installed from it. The error is "Marketplace is registered from an untrusted source".

Withdrawing trust takes more than uninstalling a plugin. When the marketplace's owner is also in doubt, remove the marketplace too. Sign-in tokens for the plugin's MCP servers are not revoked by an uninstall and can stay on the computer, so remove Claude Code from the signed-in service's connected apps if it lists them.